Fatima, a site reliability engineer, is writing the backup job for a service that runs Claude Code on behalf of several tenants. She needs to know in advance exactly which folders will hold tenant A's saved conversations and memory, even though sessions start in many different checkouts.

Two environment variables fix the location, on Claude Code v2.1.234 or later. `CLAUDE_CONFIG_DIR` sets where storage lives, and `CLAUDE_CODE_PROJECT_DIR_NAME` names the project directory within it:

```bash
CLAUDE_CONFIG_DIR=/srv/tenant-a CLAUDE_CODE_PROJECT_DIR_NAME=work claude
```

With this launch, Claude Code writes the session's transcripts to `/srv/tenant-a/projects/work/` and its auto memory to `/srv/tenant-a/projects/work/memory/`. Those paths hold whatever the working directory is, so Fatima's job can point at them directly. Both variables must be present, because Claude Code ignores the project name when `CLAUDE_CONFIG_DIR` is unset.